A higher solve rate for less money came out of one policy in Anthropic's Claude Opus 5.5 runs on its SWE-bench Pro subset. The baseline, with every coding problem at `high` effort, cost $0.29 USD and solved 94.8% to 95.8%. The cheaper policy cost about $0.17 USD and solved 96.4% to 97.5%. It attempts each problem at `low` effort and retries at `high` only those that failed, which is escalation from `low` to `high`.